A costume-rental shop's swap script retires the returns agent's old login record, reads it back, and copies its settings into a new one. The permissions and account name come through empty.

The order of operations is the cause. The record is a `wag` credential for workload authorization grants, the Claude Managed Agents beta (available by request) that lets an agent access an MCP server as itself. Once archived, a `wag` credential has no value for `scope`, `aud_tenant` or `issuer` (`Scope`, `AudTenant` and `Issuer` in C# and Go). The script should save the `auth` values while the credential is still active:

```json
{
  "type": "wag",
  "mcp_server_url": "https://mcp.example.com/mcp",
  "aud_tenant": null,
  "scope": "tickets:read",
  "issuer": "https://identity.anthropic.com/issuers/iss_abcdefghijklmnopqrstuv"
}
```

After saving, it archives the credential and creates the replacement. The issuer, a URL identifying your organization, is shared by all of your `wag` credentials.